**How long each piece lasts when you connect to a Managed Agents session**

Running `ant beta:sessions connect` involves several things with separate lifetimes: the Claude Managed Agents session, the terminal attachment and, with `--web`, a local server and a URL.

*The session* outlives the terminal attachment. Ctrl+C, or Ctrl+D on an empty input line, detaches the terminal view and leaves the session running. A later connection loads the whole history. Esc is the key that interrupts a running agent.

*The local server* exists when you pass `--web`. It listens on `127.0.0.1`, serves the Claude Console's session viewer, and stays up until you press Ctrl+C. Other machines can't connect to it, so a host with no browser has to use the terminal view. The browser page sends its requests only to the local `ant` process, which makes the API requests, and your credentials never leave the CLI.

*The URL* is the shortest-lived piece. It can be opened one time, within 2 minutes of being printed. The CLI opens it in your browser unless you add `--no-browser`. You can reload the resulting tab, but a viewer anywhere else requires running the command again.

One failure doesn't count as that single opening. The latest version of `ant` launches the viewer through a redirect file in the system's temporary directory, and a browser with no access to that directory shows an error such as "File not found" or `ERR_FILE_NOT_FOUND`. Recover in this order, on the machine that runs the CLI:

1. Paste the printed URL into a browser's address bar within the 2 minutes.
2. If that fails or the time has passed, press Ctrl+C, rerun with `--no-browser`, and paste the new URL.
3. If the new URL also fails, press Ctrl+C, rerun without `--web`, and use the terminal view.